**The redacted thinking block and its counterpart**

The redacted thinking block is one of two kinds of reasoning block that a Claude API response can contain, and the thinking block is the other. Both belong to thinking, the stable feature in which a supported model such as `claude-opus-5-6` reasons before it answers. What a response shows does not determine its cost. The Claude API bills the tokens used to think as output tokens whether or not the response shows them, and `usage.output_tokens_details.thinking_tokens` reports how much of `usage.output_tokens` went to thinking.